**Q: I assumed Claude would pass CAISey some background from my meeting notes or CRM so the answer comes back more relevant. Does the Claude for Financial Advisors plugin do that?**

A: Its rules forbid it. In Anthropic's Claude for Financial Advisors plugin, `ask-caisey.md` tells Claude that the subject is the only client detail allowed in a question to CAISey, CAIS's assistant. The subject is the household, the person or the account, named as it was handed to Claude. Nothing from the meeting, the CRM or the advisor's notes goes into the question, and neither do the client's circumstances, ages or reasons for asking.